**Automatic prompt caching: the first switch to flip**

Automatic prompt caching is the starting lever when a Claude application is billed again for the same system prompt and tool set on every call. It is a free win, meaning it lowers cost without lowering output quality, and it stays on permanently. Its weak spot is dynamic content located above the cache breakpoint, the marker that ends the cached prefix. Anything that varies between calls undermines caching there and should be moved into the user turn.